Two subagents in a Claude Managed Agents session may each call a custom tool, a tool run by your application, at about the same moment. If the SDK session tool runner in Python, TypeScript or Go serves them, the second call waits for the first, because execution is sequential. Sessions with async tools face the same queueing. Confirm that your tools can overlap, and if they can, increase the runner's `max_concurrent_calls`.